Marisol writes grant applications for a small animal rescue and uses a free Claude account. She starts each new chat by pasting in the same mission statement and last year's budget summary, and her grant conversations are buried among recipes and travel questions.

Projects in Claude solve this. A project is a self-contained workspace with its own chat history and its own knowledge base. Marisol can create one for grant writing, upload the rescue's documents to it, add context, and hold focused chats with Claude there, apart from everything else she asks about.

She doesn't need to pay for this, because projects are available to all users, including those with free Claude accounts. The free account does carry a cap: a free user can create a maximum of five projects. If Marisol wants separate workspaces for grants, newsletters, and volunteer training, those count as three of her five.